API Discovery is the NightVision plugin skill that extracts OpenAPI specifications from source code through static analysis. It works across Python, Java, JavaScript, C#, Go and Ruby frameworks, and no running application is required. The skill can also diff specs to detect breaking API changes. The NightVision plugin is listed in the Claude plugin marketplace, where this skill's direct command is given as `/api-discovery`.